A farm-sensor company hosts its token-signing public keys on a rented server and points Anthropic at `https://203.0.113.10:8443/keys`, so that its crop-report service can call the Claude API. The response is `400 invalid_request_error`.

This is Workload Identity Federation (WIF), which verifies a workload's JWT against the issuer's JSON Web Key Set (JWKS). Any `issuer_url`, `jwks.discovery_base` or `jwks.url` that Anthropic connects to has to pass three checks:

- The scheme is `https`.
- The port is `443`, whether written out or left as the default.
- The host is a public DNS hostname that resolves to public IP addresses. IP literals are not accepted.

The company's URL breaks the last two, so it needs a hostname served on port 443. The error message begins with the offending field name, as in `issuer_url: url must use https scheme`. URLs that Anthropic never fetches are exempt from these checks.